Grant-writing agents at a conservation nonprofit sign in to outside services with saved credentials. The deployment is on 0.14.0 and was never given a key for encrypting them. The volunteer administrator wonders what will break on upgrade day.

Two things can break when self-hosted Claude Managed Agents is upgraded from 0.14.0 or earlier. The first is startup: the server needs an encryption key to start. She supplies it through `CMA_STORE__CREDENTIALS_ENCRYPTION_KEY`, which is one of the database settings.

The second applies only to deployments that, like hers, had no encryption key before. Their stored credentials don't work on the new release until this command is run after the upgrade:

```bash
cma-server reseal
```

Her plan therefore has two entries: set the key before the new server starts, and run `cma-server reseal` afterward so that the agents can use their credentials again.